**Can I pre-approve `RemoteTrigger` so my agent sets up cloud scheduled tasks unattended?**

Not through an allow rule. In the Claude Agent SDK, a `RemoteTrigger` call that creates, changes, or runs a cloud scheduled task is never approved by an `allowedTools` or `allowed_tools` entry. When one of these calls reaches your `canUseTool` callback, the function that decides calls needing approval, you have to allow or deny it there.

Two permission modes can settle it earlier. `bypassPermissions` mode approves these calls before your callback runs, and the classifier used in auto mode can approve them too, so in those modes the callback may not be consulted.